# Troubleshooting Claude Code managed settings on Claude Enterprise

Managed settings are organization-wide Claude Code policies. They arrive either from the admin console (server-managed) or through IT deployment to devices (endpoint-managed), for example as a `managed-settings.json` file.

**The model allowlist does not cover the Default option.**
`availableModels` restricts which models developers can select in Claude Code. Bringing the Default model option under that same allowlist takes a second managed setting: `enforceAvailableModels`, set to `true`.

**A developer was able to edit `managed-settings.json`.**
The file lacks protection. Endpoint-managed deployment has two parts: IT pushes the file to all developer machines with a tool such as Intune, Jamf, SCCM or Puppet, and IT applies OS-level permissions that keep end users from modifying it. Redeploy the file and set those permissions.

**A message meant for all users does not appear.**
Check that `companyAnnouncements`, the setting that displays messages to every Claude Code user, holds an array of strings:

```json
{
  "companyAnnouncements": ["Use /login and choose the Enterprise organization."]
}
```

If the format is right, run `/status` to see which managed source is active. The two channels don't merge, and when server-managed settings deliver any keys, endpoint-managed settings are ignored entirely.

**Local transcripts are kept for a shorter or longer time than expected.**
Look at `cleanupPeriodDays`, the retention period for local session data, which covers transcripts and other application files. Claude Code's default is 30 days. A managed value of `7` cuts that to seven days, and a developer's user or project settings cannot override a managed value.